**Q: Which part of the Steadybit plugin handles the actual chaos experiments, and what does it cover?**

That is the component named `steadybit`, one of two in the Steadybit plugin on the Claude marketplace (the other is `get-started`). Its listing says it uses the Steadybit MCP server for four kinds of work: exploring a system under test, assessing service reliability, designing and running chaos experiments, and explaining experiment runs. Among the topics it covers is the order of tool calls, meaning the sequence in which tools are called. That ordering is one topic among others, according to the listing's description of the component.